A travel-site developer named Oren has started writing a dictionary lookup. His app streams itineraries from the Claude Messages API, and after a dropped connection it must decide whether "take the cab" is finished or is the start of "take the cable car".

He can skip the lookup. Before sending the request that asks Claude to continue, the app removes the last word of the saved text, so "take the cab" becomes "take the". The saved text now ends on a whole word. When the resumed text arrives, the app puts the space back between the two parts, unless the resumed text already starts with a space or punctuation.

The technique has limits. It works in languages that put spaces between words, so Oren should check which languages his site serves. Resuming by sending saved text also applies to text only, on Claude 4.6 and later models.